Claude Code is an agentic tool for collaborating with Claude on coding tasks. Developers use it directly from their terminal and delegate work to Claude there. The tasks that can be handed over range from code migrations to bug fixes, as Anthropic describes the tool on its AI agents solutions page.